**How do I allow or block plugin marketplaces hosted on claude.ai in Claude Code? They have no git repo for me to list.**

Match them by host. In Claude Code v2.1.273 or later, add a `hostPattern` entry, a regular expression on the host, that matches `claude.ai`. Put it in the managed `strictKnownMarketplaces` allowlist to allow, or in `blockedMarketplaces` to block:

```json
{ "source": "hostPattern", "hostPattern": "^claude\\.ai$" }
```

On the allowlist, the entry lets in your organization's claude.ai marketplaces and the claude.ai default marketplaces. Two kinds remain excluded: a marketplace made of a member's own claude.ai uploads, and one whose scope claude.ai didn't state.